Priya manages desktops for an architecture firm. A designer asks her why Claude sometimes stops short of deleting a folder on its own, even though she let it work without approving every step, and Priya wants to know what leaves the laptop when that happens.

The firm runs Claude Desktop on 3P, a deployment where the administrator chooses the model provider, and the designer is using Auto mode. In Auto mode a safety check reviews Claude's actions and blocks the ones it judges risky, which accounts for the stopped deletion. The session asks the model provider to perform that review. Every request that asks for a review describes the session to the provider, including details such as folder paths and a user name. Priya can tell the designer that the block came from this check, and that the provider received those session details along with the review request.